**Questions and answers on combining Claude skills with MCP servers**

*Where has Anthropic explained the relationship?*
The explanation is in "Extending Claude's capabilities with skills and MCP servers," dated December 19, 2025. It addresses two of the biggest questions Anthropic had heard from customers since launching Skills, namely how skills and Model Context Protocol (MCP) work together and when to use one versus the other. MCP servers give Claude access to external systems, while skills provide the context for using that access.

*Has Anthropic addressed portability of skills?*
Yes. An update on that article, dated December 18, 2025, says Agent Skills has been published as an open standard for cross-platform portability.

*How does a skill tell Claude where to look?*
It names sources and their order. Anthropic offers two illustrations. A research skill might begin with the shared drive, cross-reference against the CRM and then fill gaps with web search. A meeting prep skill might check the project page, then previous meeting notes, then stakeholder profiles.

*Both servers and skills can hold instructions, so how are they divided?*
Anthropic's rule of thumb is that MCP instructions cover correct use of the server and its tools, and skill instructions cover their use for a given process or in a multiserver workflow. Query syntax and API formats might sit in a Salesforce MCP server. Which records to check first, how to cross-reference them against Slack conversations and how to structure output for a pipeline review would sit in a skill.

*What should builders watch for?*
Anthropic warns about conflicting instructions. A server asking for JSON alongside a skill asking for markdown tables leaves Claude guessing which is right. The advice is to leave connectivity to MCP and give presentation, sequencing and workflow logic to skills.